"Your new session couldn't start" is a notice you can get when starting a Claude Code cloud session. Your prompt goes back into the box you sent it from. The fix depends on the cause. For **Connection lost**, check your internet connection and any VPN or proxy you use, then send the prompt again. For **Server error**, wait a moment before sending it again, and check status.claude.com if the notice comes back.